Priya manages a landscaping company's office and has been asked to prepare a document for the people who will interview crew supervisors. She has a blank page and no idea what belongs on it or in what order. The job-post-builder skill in Anthropic's small-business plugin has an interview guide reference that recommends five parts:

1. **Role Summary**, one paragraph on what the company is hiring for and why.
2. **Interview Stage Map**, a table of who interviews at each stage and what competency each stage assesses.
3. **Competency Question Bank**, with questions and follow-up probes for each competency.
4. **Scoring Rubric**, which defines the scores from 1 to 5.
5. **Debrief Guide**, short instructions for the discussion after the interviews.

The reference says a good guide reduces bias and improves consistency among interviewers.